The root `.claude/skills` directory is the only place that the Claude Managed Agents (beta) skill scan examines in a GitHub repository mounted with a `github_repository` resource on a cloud sandbox. A directory called `skills/` that sits outside `.claude` is missed. So is a `.claude/skills` directory inside a package subdirectory, with one qualification: skills there can still surface when the agent reads files under that subtree. For a skill to be discovered at session start, place its folder directly under the root directory.